A checklist author at a solar-panel installer is writing deployment steps for three branch offices. Two route outbound traffic through a forward proxy, and one connects directly. Each office runs a Claude Enterprise MCP tunnel, a Docker Compose stack that makes its MCP servers reachable from claude.ai.

The direct office skips the forward proxy edits altogether. The other two add `HTTPS_PROXY` in `docker-compose.yaml`, and the edit differs by service. `tunnel-client` already has an `environment` key that holds `TUNNEL_ID`, so the line joins it. `setup` has no such key, so it gets a new one:

```yaml
  setup:
    environment:
      HTTPS_PROXY: http://proxy.example.corp:3128

  tunnel-client:
    environment:
      TUNNEL_ID: ${TUNNEL_ID:?}
      HTTPS_PROXY: http://proxy.example.corp:3128
```

The excerpt omits each service's other keys. The checklist needs one exception: an office that deleted `setup` because it uses its own server certificate edits only `tunnel-client`.